**The error "object required, but have string"**

When `validate` or `plan` reports "object required, but have string" after an upgrade from 0.1.0, the configuration still writes a setting as a string. The fix is to turn the old value into a lower-case name inside braces, so `effort = "high"` is rewritten as `effort = { high = {} }` and `permission_policy = "always_ask"` as `permission_policy = { always_ask = {} }`. The message keeps appearing until those edits are made. It traces to a breaking change in version 0.2.0 of the Anthropic Terraform provider, dated 2026-12-15.